**Questions and answers: the Sentry autofix quickstart and organizations that enforce SSO**

*Can the Sentry autofix quickstart read issues from any Sentry organization?*
No. The quickstart, a Claude Managed Agents app in anthropics/claude-quickstarts, can't read issues from an organization that rejects user-bound OAuth tokens. Organizations with enforced SSO or similar identity policies can reject them on every API call, and signing in again doesn't help.

*Why is the token bound to a user?*
The Anthropic vault, which stores the credential, sends each MCP credential as `Authorization: Bearer <token>`. This holds for both `mcp_oauth` and `static_bearer`, and neither offers a field for a different scheme. Sentry's hosted MCP server treats `Bearer` as a token minted by its own OAuth flow. Such a token belongs to the user who approved it and carries that user's SSO link, 2FA and membership standing.

*Does setup fail right away?*
Consent completes and the credential saves. The failure appears afterward in one of three forms: the probe that `sentry-login` runs reports `invalid`, the session gets `mcp_authentication_failed_error`, or the MCP tool results contain 403 from Sentry.

*Is there another way to reach Sentry?*
Sentry's REST API accepts `Bearer` for org auth tokens. An agent can call it from the sandbox with an `environment_variable` vault credential in place of MCP. The quickstart's environment denies egress except to GitHub, package registries and the Sentry MCP server, and this path works only once `sentry.io` is in the environment's `allowed_hosts`.

*What does that agent give up?*
It has no MCP tools, so it has no Seer, Sentry's root cause analysis. An earlier revision of the Sentry triage quickstart shows the pattern, viewable with `git show 97c825e:managed-agents/sentry/README.md`.